Henrik plans clinical studies, and his recurring problem is deciding how to sort patients into meaningful groups. His colleagues have plenty of raw biological data, but it does not arrive in a form that tells him which patients belong together.

The Owkin connector on the Claude marketplace is presented as an answer to that problem. Sorting patients into groups is called patient stratification, and Owkin's listing says: "Use this connector to bridge the gap between raw biological data and actionable patient stratification, starting with histopathology."

The last three words set the scope. Histopathology, the study of tissue for disease, is the stated starting point, and the agent that the connector currently powers is HistoPLUS, which handles H&E slides from the TCGA database. The bridging claim is Owkin's own, and Henrik can examine it by adding the connector with the listing's "Add to Claude" button.